Lucía, a freelance bookkeeper, uses Claude in more than one organization and has shared audio from spoken conversations with Anthropic. Wanting a clean slate, she planned to go through each organization in turn and hunt down old conversations one by one.

One tap replaces that plan. In Claude for iOS or Android, "Delete shared recordings" deletes every voice recording she has shared, across every organization she uses Claude in. Two other actions also remove recordings. Deleting a chat deletes any recording Anthropic kept from that chat, which fits when only one conversation matters. Deleting her Claude account deletes all shared recordings as well. To stop sharing new ones, Lucía turns off Allow us to use your voice data in Settings > Privacy. Sharing exists on Free, Pro, Max, and Ultra plans.